**What an Access Transparency log verifier skips instead of rejecting**

Unfamiliar content in a signed checkpoint from the beta Access Transparency transparency log, read through Anthropic's Compliance API, does not always signal a problem. Suppose the body contains more than the origin, tree size and root hash: the verifier passes over text it cannot interpret, but keeps those bytes in the message it checks, because they were signed. Suppose a signature names some other origin, or begins with 4 bytes that match no key hash the verifier holds: that line is passed over too. The first case is an additional checkpoint line, and the second is a signature line to ignore.